A doctoral student in economic history wants to trace how a group of companies performed over three decades, and she asks what she needs before her AI assistant can reach back that far. She is looking at Finance Toolkit, a plugin in the Claude marketplace that supplies financial metrics to AI assistants. Adding the plugin is only part of the setup: its listing states that a Financial Modeling Prep API key is required to access 30+ years of financial data. An API key is a credential that identifies her to a data service. The listing points to jeroenbouma.com/fmp as the place to obtain one, so she visits https://jeroenbouma.com/fmp and gets a key before beginning her long-range comparison.